**Q:** Everyone audits the three main statements, but I've been burned by the backup tabs before. What gets checked on those?

**A:** Supporting schedules get four quality checks of their own in the 3-statement-model skill, found in the model-builder plugin of Anthropic's anthropics/financial-services repository. Each opening balance should equal the prior period's closing balance. The roll-forward logic, which carries a balance from the start of a period to its end, should be complete:

```
Beginning + Additions - Deductions = Ending
```

Schedule totals should tie to the line items on the main statements. Any assumptions used in a schedule's calculations should match the Assumptions tab.